SEP-1686 "Tasks" and SEP-2663 "Tasks Extension" are two Specification Enhancement Proposals (SEPs) for the Model Context Protocol (MCP) that share a subject but differ in type and date. SEP-1686 is on the Standards Track and was created 2025-10-20. SEP-2663 came later, on 2026-04-27, and is on the Extensions Track. Each of them is listed with the status Final.